An engineer at a logistics-quoting startup receives a token after the first freight broker approves paying for Claude. She considers putting it in shared config as the new credential for all brokers' traffic.

That won't work. The `access_token` returned by the code exchange in Linked billing (Claude Platform OAuth, beta) is the customer's own token. It is distinct from the token of your operator service account, the identity that your back end uses to send requests as itself. The customer's token can bill that one customer only, and it does so for up to 1 hour.

Save it per broker, as a secret. If the approval asked for the scope `billing:attribution offline_access`, the response also includes a `refresh_token` for getting new access tokens, and it must be stored as a secret too.